Between two meetings, a backend developer who maintains a payments service opens the results of a security scan. He has little time and needs to decide which items to fix this week. The Claude Security plugin for Claude Code writes its report, `CLAUDE-SECURITY-RESULTS.md`, with this kind of reader in mind. The plugin's report spec calls the markdown report "the one artifact written as prose rather than generated." Because it is what a human actually reads, the spec defines its audience narrowly: an engineer who owns the code, is busy, and "will decide in about ninety seconds whether to act on each finding." The machine-readable companion files come from a script, while this file is composed in prose for the person who has to make that quick decision.